**Two version pointers under a pin**

`latest_version_id` and `served_version_id` are the two pointers that the Claude Enterprise Plugins API keeps on a plugin: the first names the newest version and the second names the version members receive. While the plugin is pinned (`served_version_pinned: true`), a version uploaded through the API or stored by a Git synchronization moves only the first pointer. It is stored, and it reaches members only after someone chooses it. A release pipeline relies on this gap to upload each build, test it, and promote it afterward.